Priya's team validates every piece of data in its booking backend with ArkType. She wants Claude's replies checked the same way, without rewriting her schemas in Zod, but the examples she copied all call `client.messages.parse()` with a Zod helper.

The Anthropic TypeScript SDK parses structured JSON output using any library that implements Standard Schema, including Valibot and ArkType. This support is currently available under the beta namespace, so two things differ from the Zod setup: the import path and the method.

```ts
import { betaStandardSchemaOutputFormat } from '@anthropic-ai/sdk/helpers/beta/standard-schema';
```

Priya wraps her schema in `betaStandardSchemaOutputFormat(...)`, passes it as `output_config.format`, and sends the request through `client.beta.messages.parse()` rather than `client.messages.parse()`. The parsed result arrives in `message.parsed_output`.